The Affinity MCP server, the connection between Claude and the Affinity by Canva desktop app, runs locally on the user's device. Its Claude marketplace listing sets two conditions for using it. The server is only active when both Claude desktop and Affinity are running, and the user needs to stay up to date with the latest version of the Affinity desktop app.